Three Opus models, three Fable models, two Mythos models and two Sonnet models are listed for the Claude beta that cheapens a retry after a refusal. By ID they are `claude-opus-5`, `claude-opus-5-5`, `claude-opus-5-6`, `claude-fable-5`, `claude-fable-5-1`, `claude-fable-5-2`, `claude-mythos-5-1`, `claude-mythos-5-2`, `claude-sonnet-5-5` and `claude-sonnet-5-6`. These ten are the supported models of fallback credit, which works on the Messages API and is switched on with `fallback-credit-2026-07-01`.